A sales engineer used to stop mid-presentation, switch to a browser tab, and play her Loom demo from there. With Slides in Claude Desktop on third-party (3P), version 20.3155.0 or later, the deck can play the video itself. She pastes the video's link onto a slide. Decks can play videos from YouTube, Vimeo, Loom, and Google Drive, and videos are on by default, except with Claude for Government.

The player loads directly from the video's site, so her device must be able to reach that site's hosts.

A slide links to the video instead of playing it when an admin sets `artifactsEmbeddedVideosEnabled` to `false` or `disableNonessentialServices` to `true`, or when an organization on the Enterprise Admin Console is HIPAA-ready.